**What's actually in each row when I pull artifact activity for my organization from the Claude API?**

Every entry in the `data` array from Get Artifact Activity (`GET /v1/organizations/analytics/artifacts`) describes one bucket for the requested UTC day. Two keys identify the bucket. `artifact_type` is a string holding a canonical MIME type such as `text/markdown`, or `other`; Claude Code and Cowork artifacts report as `text/html`. `is_shared` is a boolean that says whether the artifacts have ever been shared.

Three numbers follow. `artifacts_created_count` is how many artifacts were created in the bucket that day, `distinct_user_count` is how many different users created them, and `published_artifacts_created_count` is how many of them have been published. The published count never exceeds `artifacts_created_count`.